**One switch for a dozen disabled channels**

Tomás administers tools for an architecture studio. Twelve project channels in Slack report "Claude is disabled in this channel", and he has started opening each one in admin settings to switch it on by hand. He finds that the channels inherit their off state from the **Slack** page.

Claude Tag offers a shorter route when the **Enable Claude Tag in this channel** switch is inherited from the **Slack** page. An Owner or a Claude Tag admin opens `claude.ai/admin-settings/claude-tag`, selects the **Slack** row on the **Channels** tab under **Claude's access**, and turns on **Respond in all channels** at the top of its **General** tab.

The change reaches beyond Tomás's twelve channels: Claude comes back on in every other channel that inherits the switch from the **Slack** page. If he wants Claude in only some of them, turning on each channel's own switch is the narrower option.